**Worked example: estimating delay in a Windows-MCP run**

A tester wants an AI agent to step through a desktop application using Windows-MCP, the MCP server in the Claude marketplace that links large language models (LLMs) to Windows. She plans a sequence of 11 actions and wants a rough idea of the waiting time between them.

**Coverage.** The plan involves typing, using the mouse, managing a window and checking what the interface shows. Windows-MCP's toolset for user interface (UI) automation has tools for keyboard and mouse control, for window management, and for capturing window or UI state, which matches those needs.

**Prerequisites.** Two things are required at minimum: Python 3.13+ and the UV package manager. For UV, the Windows-MCP listing supplies the command:

```
curl -LsSf https://astral.sh/uv/install.sh | sh
```

**Calculation.** Latency here means the delay between one action and the next. The listing states that it typically ranges from `0.2` to `0.9` seconds. Eleven actions have 10 gaps between them.

- At the low end, 10 × 0.2 seconds gives 2 seconds.
- At the high end, 10 × 0.9 seconds gives 9 seconds.

**Reading the result.** The tester can expect about 2 to 9 seconds of total latency between actions if every gap falls within the typical range. The figure is the listing's typical range and not a guarantee. Three factors determine where a run lands: the load on the system, the active applications and the LLM's inference speed.